Linked billing, a feature of Claude Platform OAuth, gives your back end two unlink routes. One is a revocation request to `auth.claude.com`. The other is the Claude API's unlink endpoint, `POST /v1/user_profiles/{id}/unlink`, on `api.anthropic.com`. Their reach differs. A revocation request can end one connection (the record that ties a customer's Claude organization to their user profile) or all of your app's connections on the profile. The unlink endpoint always ends all of them. Claude Platform OAuth is a Beta Service: its endpoints, parameters and behavior can change, and it might not be suitable for production use.